Halfway through assigning trucks, a moving company's back-office process crashes. When it returns, the paused agent is waiting, and the process has no memory of what it already answered.

After reconnecting to a paused Claude Managed Agents (beta) session, read `stop_reason.event_ids` on the latest `session.status_idle` event. It lists the calls to answer, although in a session with async tools the list can be incomplete. Apply two checks before acting:

1. A call that you already approved still shows `ask` as its `evaluated_permission`. Look through the session's events for your `user.tool_confirmation` before sending another.
2. Skip a call if its session thread has terminated, or if the thread already shows an `agent.tool_result` or `user.custom_tool_result` for the call that you didn't send.

In Python, `client.beta.sessions.events.list(session.id)` returns the history for these checks.